What single line shows both the agents a team has created and the network traffic behind that lookup? A developer maintaining a solar-installer quoting tool asks this while onboarding, after being handed a wrapper script that fetches the list and logs traffic in two separate steps.

With the `ant` CLI, the Claude Platform command-line tool, both happen in one command:

```bash
ant --debug beta:agents list
```

The `beta:agents list` part follows the CLI's `resource action` pattern and lists agents. Agents are a beta resource, which explains the `beta:` prefix. The `--debug` flag adds the underlying HTTP request and response, headers and body included, and prints them to stderr. The API key is redacted in that trace, appearing as `Authorization: Bearer <REDACTED>`. The two-step wrapper has nothing left to do.